**Planned signing-key rotation: notice and verifier updates**

A planned rotation of the signing key for the Access Transparency transparency log (beta) is announced, with its switch date, in Anthropic's published key fingerprints no less than 30 days ahead. Verifiers react according to their design. One of your own that pins the published fingerprints must have the new fingerprint and its switch date before that date arrives. One that stores the verifier key set locally fetches the set again upon meeting a signature whose key hash it does not hold.